**How long does Claude Code wait for the server to begin responding before it gives up on a request? Does a huge prompt get more time?**

That wait is governed by Claude Code's first-byte deadline, which aborts a request when no response headers come back after it was sent. For the first attempt, the default is 180 seconds on the direct Anthropic API. It is 300 seconds on Claude Platform on AWS, and also on Amazon Bedrock, where the deadline is opt-in through `CLAUDE_ENABLE_BYTE_WATCHDOG_BEDROCK=1`.

Bigger requests do get more time: one extra second per 32KB of request body. A 320KB body sent to the direct Anthropic API would therefore wait 190 seconds by default. These figures describe the first attempt only.